**Writing a cutover plan for Claude Models on Google Cloud (Anthropic managed). Can the new code keep referring to the files, skills and agents we created under our direct Claude API account?**

Plan on not having them. Setting up this platform creates a new Anthropic organization, and your files, skills, batches and Managed Agents resources stay in the old one. List everything of those four kinds that your application depends on, and include a step for creating what you need in the new organization.

Add a line for betas as well. When a beta is limited to selected organizations, access belongs to the organization that received it. You can use that beta on Claude Models on Google Cloud (Anthropic managed) only if the new organization has the same access.